**Q: I'm new to this. Which of the Sumsub tools in Claude actually make something new, rather than look things up?**

Three of the 18 tools in the Sumsub integration for Claude are creation tools, and each has `create` in its name:

```
applicant_create_individual
applicant_create_company
verification_link_create
```

The first two divide applicant creation by type, with one tool named for individuals and another for companies. The third is named for verification links. These names line up with two abilities that Sumsub's Claude marketplace listing describes for a connected Sumsub account: onboarding applicants and generating verification links. Most of the other tools end in `_get` or `_list`.